An instructor records coding lessons in Claude Code, and gray text he never typed keeps appearing in the input box, confusing students who watch the videos.

That text is a prompt suggestion, one of the grayed-out predictions Claude Code shows in the prompt input. The `promptSuggestionEnabled` setting controls them. It is a Boolean, `true` by default, and valid in any settings file. To hide suggestions, he can turn off **Prompt suggestions** in `/config` or set the key to `false`:

```json
{
  "promptSuggestionEnabled": false
}
```

The environment variable `CLAUDE_CODE_ENABLE_PROMPT_SUGGESTION` takes precedence over the key for one session, so `CLAUDE_CODE_ENABLE_PROMPT_SUGGESTION=1` brings suggestions back off camera. The key applies to claude.ai or Console accounts with telemetry on; on Amazon Bedrock, Google Cloud's Agent Platform, Microsoft Foundry, or with telemetry off, it has no effect.